Keep your bucket, and leave Anthropic's access to it in place, even when no workspace uses it anymore. Under the Enterprise Frontier Safeguards beta, a customer's own Amazon S3 or Google Cloud Storage bucket that had a workspace before and has none now gets a status of its own, which persists even if the bucket fails Anthropic's check. The Claude Console calls that status **Draining**.